**Q: My Claude for Government session list says things like "device pairing" and "single sign-on". What's the difference, and can I just get a login link emailed to me like my admin does?**

Those labels describe how a sign-in was established, and these are some of the ways it happens. **Single sign-on** means you authenticated through your agency's identity provider. **Device pairing** means a sign-in from a Claude application was approved in a browser, which links that application to your account. **Email link** means a one-time link was sent to your inbox and followed to sign in.

The emailed link depends on your role: only Primary Owners and tenant administrators can sign in to Claude for Government that way. If you hold neither role, that method isn't available to you.